**Our key is back. What should I check in the Plugins API?**

*The customer-managed encryption key for our Claude Enterprise organization was just restored. I'd like to confirm things have recovered before I tell everyone.*

Restoring the key clears every effect of the outage, so start with a read or a list. The fields `display_name`, `description`, `manifest_version`, `release_notes`, and `components` should return their values again instead of the outage's `null`. Next, retry whatever was refused: archive downloads, served-version changes, plugin and version creates, and deletes of library-marketplace plugins stop failing because of the key. A delete that returned `400 cmek_key_disabled` did not happen, so send it again. Unrelated errors are still possible, such as `409 scan_pending` while a version's content scan is processing.